Finding no `client.beta.messages.thread` on an installed Anthropic SDK can mean the package predates message threads (beta, Claude Messages API). TypeScript's `@anthropic-ai/sdk` and the PHP SDK need 1.2.0 or later. Java needs 3.2.0 and C# `Anthropic` needs 13.2.0. Python `anthropic` and Ruby need 2.2.0, and Go's `github.com/anthropics/anthropic-sdk-go/v2` needs v2.2.0. Older releases lack the helper, and they also lack the `thread` request parameter and the `thread` option on the tool runner.